**Troubleshooting Claude for Excel: missing models and missing conversations**

Claude for Excel is the Excel add-in in Claude for M365, available on Pro, Max, Team, and Enterprise plans.

**A model from Claude.ai is not in the add-in's list.** Claude for M365 offers a curated subset of Claude models, the ones that work best for Office tasks, so a shorter list is normal. Your organization's model access settings apply as well, and a model shows up only if your role permits it.

**The list does not follow your Claude.ai settings.** Check how the add-in connects. Through Amazon Bedrock, Google Cloud Vertex AI, Microsoft Foundry, or an LLM gateway, the models come from that platform and your admin's configuration, not from Claude.ai model access settings.

**A conversation did not reopen automatically.** In a workbook where you used the Claude pane before, it reopens your latest conversation there and shows a notice; New chat starts over. If you opened a copy, or the same workbook under another name or folder, the pane only offers that conversation. Select Continue to reopen it.

**History is absent on a second computer.** Chat history lives locally in the browser, in IndexedDB storage, and does not sync across devices. Reinstalling the add-in or switching between Claude add-ins leaves it in place. Anthropic also reported that some Windows users were missing chat history and uploaded skills after the September and October 2026 Microsoft 365 updates.

**You want the history gone.** Clear it from Settings at any time. Only the browser copy is removed; messages and attached files that Anthropic keeps are not deleted.